**Comparison: The Prospect Summary and the Full Proposal in Claude for Financial Advisors**

Anthropic's Claude for Financial Advisors plugin for Claude Cowork includes a prospect-intake skill, and that skill's prospect summary template separates a record of what was reviewed from the proposal material that comes later. The template lives at `skills/prospect-intake/templates/prospect-summary-template.md`.

**What the summary contains.** It is titled "[Prospect Name] — What We Reviewed", and its header names the advisor and gives the prepared date. Its three sections are descriptive:

- Accounts in Scope shows the type, the custodian or provider, and the statement date of every account.
- Holdings Snapshot names, account by account, the tickers or funds held.
- Total Assets Under Review states the total across all accounts, or "— not shown on file provided" if any account's value couldn't be read.

**What the summary leaves for later.** An italic note at the end of the template names four things the document is not: an investment proposal, an allocation recommendation, a fee quote and a performance projection. The note reads in full:

> *This confirms what was received and reviewed. It is not an investment proposal, allocation recommendation, fee quote, or performance projection — those come separately once the full proposal is built.*

**How this fits the plugin.** The plugin's README describes the division of work this way: Claude gathers, organizes, summarizes, compares and presents information, while the advisor exercises judgment, makes the recommendation and gives the advice. The README also describes the plugin as educational and operational support for advisors and says that it is not investment, legal or tax advice.